The Claude Code Monitoring template is a ready-made dashboard for Google Cloud Monitoring. It takes Claude Code's OpenTelemetry metrics and presents them as a single view of adoption, coding activity, token usage and estimated spend. With it, a team rolling out Claude Code on Google Cloud can follow usage and costs by user and by model. The template can be copied directly from within the Cloud Monitoring console.